Two business units share one Google Vertex AI deployment of the Claude add-in for Microsoft Office, but each has its own monitoring team. Oleg, the identity administrator, has been maintaining two near-identical manifests to send each person's traces to the right server.

In direct provider deployments of Office agents, the Azure Entra ID directory extension channel sets the custom OpenTelemetry collector per user. Oleg registers the keys as Entra ID directory extension attributes, then sets each person's values with a Microsoft Graph PATCH against the user object. The add-in reads them from the user's ID token using Nested App Authentication (NAA): the claim `extn.otlp_endpoint` maps to `otlp_endpoint`, and `extn.otlp_headers` maps to `otlp_headers`.

This channel requires `entra_sso=1` in the manifest URL parameters, which enables NAA token acquisition. Azure encodes directory extension values as single-element arrays in the token, and the add-in unwraps them automatically.